**Q: Is there a ready-made server for trying multi-round tool results in the MCP Inspector before I write my own?**

Yes. The Inspector repository ships `test-servers/configs/mrtr-showcase-http.json`, one modern (2026-07-28) server that bundles every shape of multi-round tool result (MRTR), where a tool returns `input_required` and the client retries after answering. With the repo and its test servers built, start it from the repo root:

```bash
node test-servers/build/server-composable.js --config test-servers/configs/mrtr-showcase-http.json
```

The server prints its URL on stderr. Three good tools to begin with:

- `mrtr_confirm` runs a single elicitation round.
- `mrtr_two_step` runs two elicitation rounds, threaded through `requestState`.
- `mrtr_sample` embeds a sampling request, which the Inspector routes to the Sampling panel.

The Inspector's Protocol Era defaults to `legacy`, so switch it to `modern` or `auto` first.